**I'm a bookkeeper working in QuickBooks Online. Does the Windsor.ai for Finance plugin have anything specific to it, or just the general finance skills?**

It has a dedicated skill named quickbooks. This skill analyzes and updates QuickBooks Online through Windsor.ai, so it covers changes as well as analysis. It is intended for when a user asks Claude about QuickBooks income, expenses, profit and loss, invoices, bills, payments, accounts or vendors. A request to look at profit and loss or at bills from vendors fits that list. QuickBooks also appears in the plugin's broader skills: finance-insights reports across six services including QuickBooks, and finance-manage makes confirmed changes to QuickBooks transactions.